**I want my Claude agent to reason harder on reorder decisions. Would raising `max_tokens` or switching `display` do it?**

The setting to reach for is effort. For an agent using adaptive thinking on the Claude API, effort is what you adjust to change how much Claude thinks, whether more or less. The `display` value `"summarized"` serves another purpose: it gives thinking blocks text to print.

Verify the change with numbers. For each turn, add up `response.usage.output_tokens` and `response.usage.output_tokens_details.thinking_tokens` across all requests in the Python SDK, then ask the same questions at a different effort and compare the totals. The summaries won't help with that comparison, because they don't show what the thinking cost.